**Worked example: a customer editor built with Vaadin Skills**

Suppose that a developer with the Vaadin Skills plugin from the Claude marketplace needs a view for editing customer records in a Vaadin Flow (Java) application. All that exists so far is a screenshot of the intended design. Three of the plugin's skills match three stages of this job.

**Stage 1: lay out the view.** An entity editor is one of the view types that `vaadin-form-layout` handles, alongside forms and data-entry views. The skill builds the visual structure and layout from any spec source, so the screenshot qualifies as input. A Figma URL, a piece of text or a prompt would qualify as well.

**Stage 2: test the use case.** To verify that editing a customer works end to end, the developer turns to `vaadin-browserless-testing`. The tests that this skill writes are called browserless because they verify use cases inside the JVM (the Java Virtual Machine), without a browser or a server.

**Stage 3: review the code.** Imagine that the view has since gained some hand-written helper code. `vaadin-usage-review` looks through Vaadin code for custom workarounds where Vaadin already has an official API or component. It only reports them and edits nothing, so any replacement is a separate step after the review.

**Reference material.** The plugin also includes the hosted Vaadin MCP (Model Context Protocol) server. Its connection goes to mcp.vaadin.com, and it provides API lookup and current Vaadin documentation.